# Worked example: summarizing findings and a published report

An application built on the TypeScript Agent SDK prints a summary after Claude calls two tools: `ReportFindings`, which reports a list of findings, and `Artifact`, which publishes a page. `ReportFindings` requires Claude Code v2.1.196 or later.

Suppose the `ReportFindingsOutput` value is this:

```typescript
const result: ReportFindingsOutput = {
  count: 1,
  level: "high",
  findings: [
    {
      file: "src/cart.ts",
      line: 42,
      summary: "Total ignores quantity",
      failure_scenario: "Two units are billed as one",
      severity: "important",
      verdict: "CONFIRMED",
      outcome: "fixed",
    },
  ],
};
```

Here `count` is the number of findings reported, and `level` repeats the value Claude passed. It is optional, and its possible values are `"low"`, `"medium"`, `"high"`, `"xhigh"` and `"max"`. The `findings` array is echoed back for the result body.

Only `file`, `summary` and `failure_scenario` are guaranteed on a finding. The fields `line`, `short_summary`, `category`, `severity`, `verdict` and `outcome` may be absent, so the printer supplies fallbacks:

```typescript
for (const f of result.findings) {
  const where = f.line !== undefined ? `${f.file}:${f.line}` : f.file;
  console.log(`[${f.severity ?? "unrated"}] ${where} ${f.short_summary ?? f.summary}`);
}
```

This prints `[important] src/cart.ts:42 Total ignores quantity`. Severity can also be `"pre_existing"` or `"nit"`, verdict can be `"PLAUSIBLE"`, and outcome can be `"skipped"` or `"no_change_needed"`.

For the published report, the publish form of `ArtifactOutput` supplies `url` to link to and `path`, the local path that was published. The application labels the link as a redeployment when `updated` is true and prints each string in `warnings`, the publish-time advisories.